**`ExtraFields`, `Optional.empty()`, `Nullable::Null` and `BetaFallbackParam`: null `speed` by SDK**

Five Claude SDKs each have a dedicated form for a null `speed` on a fallback entry, which names the model that takes a refused request.

| SDK | Form |
| --- | --- |
| Go | `ExtraFields: map[string]any{"speed": nil}` |
| Java | `.speed(Optional.empty())` |
| Rust | `Nullable::Null` |
| C# | `new BetaFallbackParam(model) { Speed = null }` |
| PHP | `BetaFallbackParam::with(model: $model)->withSpeed(null)` |

Client-side fallback uses this null to remove `speed` from the retry.